**If I resend captured requests, will my tools fire again?**

*I want to replay saved agent traffic to test whether Claude Fable 5.1 thinking blocks survive my history handling. I figure no tool can run, since it's only a recording.*

That holds for your application's own tools. Replaying a captured Claude API request does not run them, because the capture already holds their results.

Server-side tools are different. If the request includes web search, code execution or MCP connectors, they run again on the API side whenever the model calls them. To prevent that, set `tool_choice` to `none` on replayed requests that declare tools, as the replay script `drop_block_probe.py` does. Keep the tool definitions in place, since the preserved-thinking check compares the tool set.